**Worked example: replacing an `ant__` custom tool in Claude Managed Agents**

A team has an agent in Claude Managed Agents (beta) with two older custom tools, `ant__current_weather` and `forecast_weather`. The sessions they already created are unaffected, but new ones are refused with a 400 error. The cause is the `ant__` prefix. A new session is rejected when such a tool sits on its agent after overrides, or on any agent listed in `predefined_agents` under `subagents` or `workflows`.

The agent also rejects any update unless that update sends `tools` without the `ant__` name. The next update therefore has to rename or remove `ant__current_weather`.

Since they must rewrite `tools` anyway, the team folds both related operations into one tool with an `action` parameter, because fewer and more capable tools reduce ambiguity when Claude selects one. The entry uses the standard fields: `"type": "custom"`, `name`, `description`, and `input_schema`.

```json
{
  "type": "custom",
  "name": "get_weather",
  "description": "Gets weather for one city. Use it for questions about present conditions or the forecast, and not for past weather. Set action to current for conditions now or to forecast for coming days. The location must be a city name.",
  "input_schema": {
    "type": "object",
    "properties": {
      "action": { "type": "string", "description": "current or forecast" },
      "location": { "type": "string", "description": "City name" }
    },
    "required": ["action", "location"]
  }
}
```

The description runs four sentences, within the recommended three to four, with more reserved for complex tools. It covers purpose, when to use and avoid the tool, parameter meanings, and a limitation. Detail of this kind is by far the biggest factor in tool performance.